**Q: The Group mappings page in Claude for Government refuses my seat tier. It has a $0 spend limit. An older mapping to a similar tier is still there. Bug?**

It is intended. Claude for Government release 2026.11.03.1 made a breaking change to the Admin Console's Group mappings page so that it refuses a seat tier that allows no models or has a $0 spend limit. The reason given was that the group's members could not have used Claude for Government on such a tier. A mapping that already pointed at such a seat tier stayed, which explains your older one. For a new mapping, choose a tier that allows a model and doesn't have a $0 spend limit.